**Code review: a Linux setup script for Claude Cowork**

A teammate submitted these lines for a mix of x64 and arm64 Ubuntu machines. Each machine gets Claude Desktop on Linux (beta) from a downloaded .deb file, and everyone is on a Team plan, one of the paid plans that include Claude Cowork, the desktop feature for multi-step tasks.

```bash
# after installing the Claude Desktop .deb, on every machine
sudo apt install qemu-system-x86 ovmf virtiofsd
```

**Comment 1: correct for x64.** After a direct .deb install on x64, `sudo apt install qemu-system-x86 ovmf virtiofsd` is the right command for QEMU and the supporting packages that Cowork's virtualization depends on.

**Comment 2: wrong for arm64.** Those machines take other packages. Please split the step by architecture:

```bash
# x64, .deb installed directly
sudo apt install qemu-system-x86 ovmf virtiofsd

# arm64, .deb installed directly
sudo apt install qemu-system-arm qemu-efi-aarch64 virtiofsd
```

**Comment 3: "every machine" may be too broad.** With unified Claude, the experience in which chat and Cowork are one, tasks run in the cloud and virtualization is optional. The packages are needed only on computers where Claude will run commands locally.

**Comment 4: the step can disappear.** If we set up Anthropic's apt repository and run `sudo apt install claude-desktop`, QEMU and the supporting packages are pulled in automatically. The manual step exists only because the script uses the .deb file.